A single model setting can cover several deployments of the same application. If one copy runs against Microsoft Foundry, another against Claude Platform on AWS, and a third against the Claude API, all three name Claude Opus 4.8 with an identical string. Both Google Cloud offerings, Claude Models on Google Cloud (Google managed) and Claude Models on Google Cloud (Anthropic managed), accept that string too. Only the two Amazon Bedrock platforms differ. For these five of the model's seven platforms, the value to send is `claude-opus-4-8`.